**Newcomer here, using Claude Mythos 5. I want Claude to keep chatting while my export job runs for a few minutes. Which platforms allow that with this model?**

What you're describing is async tools on the Messages API: your application answers the export call with a `tool_result` whose `status` is `"running"`, then sends the outcome when the job ends. Claude Mythos 5 supports this on the Claude API, Claude Models on Google Cloud (Anthropic managed and Google managed), Microsoft Foundry (hosted on Anthropic), and Amazon Bedrock.

Three platforms don't list Claude Mythos 5 for async tools: Amazon Bedrock (bedrock-runtime), Claude Platform on AWS, and Microsoft Foundry (hosted on Azure). Watch the similar names, since only one of the three AWS offerings and one of the two Foundry hosting options list the model.